**Form posts to `/auth/claude`, same origin. CSP has `form-action 'self'`. Enough?**

No, one more host is needed. When the Claude button (the sign-in or Linked billing button of Claude Platform OAuth, currently a beta) is a submit button inside a form, the form's action is your own route, but that route redirects to `https://auth.claude.com`. For that reason, a Content Security Policy that has a `form-action` directive needs that host added to it:

```
Content-Security-Policy: form-action 'self' https://auth.claude.com
```

Keep whatever the directive already lists and append the host. The requirement applies when two things are both true: the button submits a form, and your policy includes `form-action`. A policy without that directive has nothing to add it to.